**My thinking-token counter keeps climbing across questions, and I wanted one figure per question. Where do the counters belong? (Python, Claude API tool loop.)**

Reset them inside `ask()`, the function that handles one question, just before the loop. Update them right after each request and print once the loop ends:

```python
def ask(question: str) -> None:
    messages.append({"role": "user", "content": question})
    output = thinking = 0
    while True:
        response = send()
        output += response.usage.output_tokens
        if details := response.usage.output_tokens_details:
            thinking += details.thinking_tokens
        messages.append({"role": "assistant", "content": response.content})
        if response.stop_reason != "tool_use":
            break
        # append tool results here
    print(f"Turn: {output} output tokens, {thinking} for thinking")
```

`send()` wraps `client.messages.create` and returns the response. Since the additions come before the `break`, the turn's final response is counted as well.